A volunteer who maintains a cycling club's website has to add an entry to the domain's settings, correct another and remove an outdated one. The club's domain is registered with Muumuu Domain, and he wants to do this in a chat.

These entries are DNS records, and GMO Pepabo's MuuMuu Domain plugin for Claude lets users list, create, update and delete them. Five tools cover the job:

- `list-me-dns-records` and `list-me-dns-records-by-fqdn` for listing records
- `create-me-dns-record` for adding one
- `update-me-dns-record` for changing one
- `delete-me-dns-record` for removing one

The plugin reaches the Muumuu Domain service through a remote MCP server. He would begin by listing the existing records, then create the new one, update the incorrect one and delete the outdated one.